`ant apply` is the `ant` CLI command that creates the webhook-demo agent in anthropics/claude-quickstarts from the file `agents/webhook-demo.md`. The command treats the file as two parts. Its frontmatter, the block between the `---` lines, is sent as the agent's configuration, and the text below that block is sent as the system prompt. Afterwards `ant apply` records the agent's ID and version in `claude-lock.json`. It is run from the `webhook-demo` directory and needs `ant` 2.0 or later:

```sh
ant apply .
```